**Decision guide: managing CLAUDE.md files at scale**

CLAUDE.md files are special files that Claude automatically pulls into context at the start of a new conversation in Claude Code. Anthropic's guide "Scaling agentic coding across your organization" offers advice for the following common decisions.

**Does this information belong in CLAUDE.md?** If it concerns repository etiquette, developer environment setup or an unexpected behavior particular to the project, the guide calls CLAUDE.md an ideal place for it.

**Should the file stay with one developer or be shared?** Anthropic says the real power of these files emerges when they are shared strategically across teams and organizations. Shared files create a knowledge layer that scales AI-powered development.

**Does this pull request need a CLAUDE.md update?** Include one if an architectural decision has changed, a new development pattern has emerged or a team convention has evolved. The guide's standard is that CLAUDE.md changes get the same rigor as documentation updates.

**Should branches carry different content?** Consider it when development patterns are significantly different across branches, as they can be between feature branches and release branches. In that case the guide suggests branch-specific CLAUDE.md content that reflects the current development focus.

**Should new hires read the file?** Yes. Anthropic recommends adding review of the project's CLAUDE.md file to the developer onboarding checklist, because new team members should understand both the codebase and how Claude Code should be used in the project context.